The help center of a fantasy-football newsletter tool has a line about how long the model provider keeps requests. It was written when the tool called the first-party Claude API. After a move to Claude Platform on AWS, the developer wonders whether the line is stale and how a no-retention arrangement would be obtained.

The data retention policy is the same: Claude Platform on AWS follows the policy of the first-party Claude API. Zero Data Retention (ZDR) is available on request, and an organization gets it by contacting its Anthropic account representative to have it enabled.

The help text shouldn't promise ZDR for every model, though, because an arrangement might not apply to all of them. Models designated as Covered Models, including Claude Opus 5.6, require 30-day data retention unless the organization qualifies to use them under ZDR.